**Q: I've used the Claude for Legal plugins for a while and the text outputs carry a reviewer note. I assume it still has to appear when the result is a dashboard?**

Yes, it does. The dashboard template (`references/dashboard-template.md`) in Anthropic's claude-for-legal repository makes the reviewer note the third part of every dashboard, after the summary stats and before the charts. It uses the same one-block format as any other output and covers sources, scope, flags and before-relying items. The template's stated reason is short: "Dashboards don't skip the safety metadata." That fits the repository's README, which says every output from these plugins is a draft for attorney review and not legal advice.